A study-guide generator splits work among several agents. The developer wants to display one helper's progress but has only the session ID, and his workaround is to assume the second item in a list is the helper.

Claude Managed Agents (beta) marks the relationship directly. In a multiagent session, each session thread has a `parent_thread_id` field. It is null on the primary thread and non-null on child threads, where subagents run. With the Python SDK, he lists the threads through `client.beta.sessions.threads.list(session.id)` and filters on that field:

```python
child_thread = next(
    thread
    for thread in client.beta.sessions.threads.list(session.id)
    if thread.parent_thread_id is not None
)
```

This picks the first child thread in the listing. Its `child_thread.id` is then used to open that thread's own event stream, which is where the subagent's live text previews appear.